An IT lead at an architecture firm, Hana, has just started with Claude Enterprise. She lists her organization's Plugin collections, expecting to find the default one where uploads land, but nothing like it appears, and she suspects a setup mistake.

What Hana is looking for is the library marketplace. It is the organization-owned plugin marketplace with source `manual` (meaning its Plugins are uploaded), and it receives uploads when no marketplace is named. It does not exist at first: it is created the first time something is put in it, and `GET /v1/organizations/plugin_marketplaces` lists it from then on. Its absence before any such upload is expected.

```bash
curl 'https://api.anthropic.com/v1/organizations/plugin_marketplaces?owner_type=organization&source=manual' \
    -H 'anthropic-version: 2026-10-21' \
    -H "Authorization: Bearer $ANTHROPIC_API_KEY"
```

This Plugins API call is available only to Claude Enterprise organizations, and not to those with HIPAA readiness enabled.